A professor converting handwritten notes benefits from both a finished chapter to view and an editable version to change or reuse. In the Claude Academy example on course materials, Claude supplied one file for each purpose. The finished view was a compiled 6-page PDF named calculus-integration-chapter.pdf. For direct edits, or as a template for further chapters, Claude provided the LaTeX source under the name calculus-integration-chapter.tex.